**Observe mode, enforced policies and a missing Claude Approvals check**

Claude Approvals reports who still has to approve a GitHub pull request, following a policy that is either in observe mode or enforced. In observe mode, a pull request that targets a branch other than the default branch gets no check, unless it changes a policy or classifier file. Under an enforced policy, the check can also be missing when no rule covers any file that the pull request changes.